A developer at a board-game publisher sketches a plan for the rulebook-editing agent: lift the spending limit so a long chapter can finish, then put a limit back on afterward. The second step would fail.

In Claude Managed Agents (beta), removing a session's budget is one-way. A session whose budget has been removed can never receive a new one. Whenever a cap should remain in force, the budget is changed in place. With the Python SDK:

```python
updated_session = client.beta.sessions.update(
    session.id,
    budget={
        "type": "limit",
        "max_list_cost": {"amount": "500", "currency": "USD"},
    },
)
```

The `amount` is a string of whole US cents, so `"500"` means $5. The new value has to be strictly greater than the session's consumed list cost (its spend at public list rates). The publisher can give the chapter more room this way while the session stays capped.